When a pattern must accept variable input, such as any amount of spacing or one of several words, it relies on regex metacharacters. Repetition is expressed with `+` for one or more, `*` for zero or more and `?` for zero or one, while `|` means OR. For classes of characters, `\s` covers a space, tab or newline, `\d` covers 0-9, `\w` covers a-z, A-Z, 0-9 and the underscore, and `.` stands for any character. These eight are the common metacharacters that the writing-hookify-rules skill gives for rule patterns in the hookify plugin (anthropics/claude-plugins-official).